The mock-up for an events agency's dashboard shows a toast after a conference helper is shelved: "Helper put away. Undo?" The developer needs to know what the Undo link would call, and what happens to attendees who are chatting at that moment.

In Claude Managed Agents (beta) the link has nothing to call. ArchiveAgent is permanent, and there is no unarchive operation:

```
POST /v1/agents/{agent_id}/archive
anthropic-beta: managed-agents-2026-04-01
```

Archiving makes the agent read-only, so its configuration can no longer be changed. New sessions cannot reference it. Sessions that already use the agent continue, which means that attendees in mid-conversation are not cut off.

The design should swap the Undo toast for a confirmation dialog shown before the request, saying that this is the agent's final state. The Python and TypeScript method is `client.beta.agents.archive`, and Go's is `Agents.Archive`.